**Model and MCP calls that resume right after a restore**

Model and MCP calls can resume the moment the servers of a self-hosted Claude Managed Agents deployment come up on a restored database, which is earlier than an administrator can pause the agents again. These calls belong to unfinished turns that restart. When even a few minutes of use would be too long, act on the vault credential itself: ahead of the restore, have it revoked at the issuing service.